**Reusing code that expects a `Message` after switching to streaming**

A Java codebase may already have methods that take the `Message` returned by a regular Claude API call. Moving to `createStreaming` produces separate events instead. The Anthropic Java SDK can record those events as they pass and assemble an object similar to the non-streaming result, available after the last event. The helper for this is `com.anthropic.helpers.MessageAccumulator`.

```java
MessageAccumulator accumulator = MessageAccumulator.create();

try (StreamResponse<RawMessageStreamEvent> streamResponse = client.messages().createStreaming(params)) {
    streamResponse.stream()
        .peek(accumulator::accumulate)
        .forEach(event -> IO.println(event));
}

Message message = accumulator.message();
```